**Where an MCP client finds the details of a scope error**

Two places can tell an MCP client why its scopes fell short. One is the response from the authorization server, the component that issues access tokens. The other is the `WWW-Authenticate` header, which an MCP server SHOULD send with an HTTP 403 response when a token has insufficient scope at runtime. Reading the error from either place comes before the client chooses scopes or re-authorizes, and it forms the opening step of the step-up authorization flow in the Model Context Protocol authorization specification (2026-07-28).